**We run Claude Code on Amazon Bedrock with tracing enabled, and model requests carry no `traceparent` header. Expected?**

Yes. With beta tracing active, Claude Code adds the W3C `traceparent` header automatically to model requests from your conversation and subagents in two cases: when they go directly to the Anthropic API, and when they go to Claude Platform on AWS with `ANTHROPIC_AWS_BASE_URL` unset.

For Amazon Bedrock, Google Cloud's Agent Platform, Microsoft Foundry, or Claude Platform on AWS with `ANTHROPIC_AWS_BASE_URL` set, you have to turn the header on:

```bash
export CLAUDE_CODE_PROPAGATE_TRACEPARENT=1
```

In every case the header holds the context of the `claude_code.llm_request` span, the span Claude Code records for an API call.